**Sequence and completeness in a case timeline**

A case timeline can go wrong by misstating how events relate in time or by leaving out something important. Both possibilities need a lawyer's attention when the timeline was generated from discovery documents by Claude. Before relying on it, the lawyer confirms that the time relationships among the events hold up and makes sure every key event is present.